**How many tools does the Zoho CRM connector expose to Claude, and what are they called?**

Four tools appear in the Zoho CRM connector's listing in the Claude marketplace, and every name starts with the prefix `ZohoMCP_`:

- `ZohoMCP_executeTool`
- `ZohoMCP_getFeatures`
- `ZohoMCP_getSchema`
- `ZohoMCP_listTools`

The same listing describes the connector's capabilities separately, in four areas: insights, record management, customization, and workflow automation. Those areas cover tasks such as querying modules with COQL, running bulk operations on records, creating custom fields, and updating workflow rules. Users ask Claude for that work in plain language.